# Design note: rules, hooks, and files around a `/ship` or `/steward` watch

A watch is the work that Claude keeps doing on a pull request in Claude Code, after `/ship`'s review or after you type `/steward`. Your configuration can keep a watch from starting, and it can end one that is running.

**Deny rules act at both moments.** Before the start, a deny rule on a needed command such as `git push` means no watch begins, and Claude's message identifies both the command and the settings where the rule lives. Removing the rule requires the agreement of whoever set it, and a rule in managed settings goes to your administrator. During a watch, the same kind of rule ends it with the reason `a deny rule now blocks a command that the watch runs`. Versions before v2.1.331 say `forbids` in place of `blocks`. To find the rule, type `/permissions` in a terminal session or open your settings files.

**Project hooks that could approve commands prevent the start.** A `PermissionRequest` or `PreToolUse` hook on shell commands in the checkout's `.claude/settings.json` is an example. Follow the message, which gives the file and the change to make.

**Changed files end a watch.** When a file that `gh`, `git`, or `/steward` relies on changes, the watch stops. Ordinary actions can cause this:

- `git push -u`, `git branch -u`, and `git remote add` change git's settings.
- An editor such as VS Code can add a setting to `.git/config` when it opens the repository or when you switch back to it.
- Answering a permission prompt with "Yes, and don't ask again" makes Claude Code write `.claude/settings.local.json`.

Review what changed first. Then type the command that the `Stopped watching` line gives, which starts the watch again.